Dashboard reporting on the Zoom meetings of all users starts with List meetings, Get meeting details and List meeting participants. Quality of service (QoS) comes from Get meeting participant QoS, List meeting participants QoS and List meeting participants QoS Summary, while Get meeting sharing/recording details and Get post meeting feedback complete the set. The meetings-only classic OAuth scope associated with these APIs, as listed in the partner-built Zoom plugin for Claude, is `dashboard_meetings:read:admin`.